A human resources partner is fielding questions from staff about what their days will look like once AI handles more of the repetitive work. The survey behind the 2026 State of AI Agents Report offers leaders' observations on this. Anthropic and the research firm Material surveyed over 500 technical leaders, and nine in 10 reported that AI agents were shifting how their teams work. According to those leaders, employees were spending more time on strategic activities, relationship building and skill development rather than routine execution. The partner should note that the finding reflects what leaders reported, as Anthropic published it on December 9, 2025.